"We already buy everything through Google Cloud," says the lead engineer at a ski resort, who wants an assistant that drafts the daily snow report. Her question is whether a saved, reusable assistant setup for Claude is offered there, and how mature it is.

The feature is Claude Managed Agents, in which an agent is a versioned configuration of model, system prompt, tools, MCP servers and skills. Its status is beta, and its beta header is `managed-agents-2026-04-01`. Four platforms offer it, each in beta:

- Claude API
- Amazon Bedrock
- Claude Platform on AWS
- Claude Models on Google Cloud (Anthropic managed)

The resort can therefore build on Claude Models on Google Cloud (Anthropic managed). If it later moves to Amazon Bedrock, it should check its agent setup again, because some aspects of defining an agent work differently on that platform.